**My handler for `workflow_run.error` crashed because `workflow_run_id` was null. I thought that event always meant an existing run had failed?**

It covers two cases in Claude Managed Agents (beta) multiagent sessions. `workflow_run.error` reports an error on a dynamic workflow run, or it reports a run start that the server refused. When no run was created, there is nothing to identify, so `workflow_run_id` is `null`.

Check for `null` before looking the run up in your records. The event's `error` object has a `type` and a `message`, the same two fields as `result.error` on the `workflow_run.status_ended` event, so one parser can read both. Note the different locations: `error` sits at the top level of `workflow_run.error`, and under `result` on `workflow_run.status_ended`.